Claude Fable 5.1 has two cutoff dates in its specifications, and both are June 2026. One is the training data cutoff. The other is the reliable knowledge cutoff, which is the date through which a model's knowledge is most extensive and reliable. Both fall before the model's release on September 1, 2026.